**Why files go missing after resuming a paused Skill**

Files created earlier in a turn disappear if a paused Agent Skill operation is resumed without naming its container, because the Claude Messages API then runs the continuation in a new one. Such pauses are signaled by the stop reason `pause_turn`. The fix is to send the paused response's container identifier together with the Skills list, in a single object. For a custom Skill in the Anthropic Python SDK:

```python
container = {
    "id": response.container.id,
    "skills": [
        {
            "type": "custom",
            "skill_id": "skill_01AbCdEfGhIjKlMnOpQrStUv",
            "version": "latest",
        }
    ],
}
```

The required field is `id` within `container`.